**Q: I've worked on large estates where one small change breaks three other apps. How do T-Mobile's engineers use Claude to see those dependencies ahead of time?**

A: They begin by asking Claude to build a knowledge graph, which is a map of how a system works and what it connects to. According to Anthropic's December 17, 2026 article on T-Mobile, teams consult that map before changing any code, using it to understand how neighboring applications behave and to identify dependencies. This means they do not rely solely on what individual engineers know about individual systems, many of which were built at different times for different purposes. Most of the work happens in Claude Code, directly in the terminal where engineers already work.